`created_by_actor_id` is a read-only String attribute of the `anthropic_workspace_service_account` resource, which adds a service account to a workspace in the Anthropic Terraform provider (public beta). It holds the tagged ID of the actor who created that membership. The ID takes one of two forms, `user_...` or `svac_...`.